Anthropic's guide "Using LLMs to secure source code," dated May 27, 2026, reports the effect of two verification measures across the security teams Anthropic worked with. Adding an adversarial verifier, an agent prompted to disprove each finding, roughly halved the rate of non-exploitable findings coming out of the discovery phase. Requiring that verifier to also build a proof of concept confirming the exploit brought the false positive rate to near zero. Together, the guide says, the two steps significantly reduced the triage and patching load downstream.